# Questions and answers: unusual MCP entries in Claude Code

Claude Code treats imperfect Model Context Protocol (MCP) server entries in different ways: some are skipped, some load with a warning, and some wait without being reported as a problem.

**What happens if I name my server `computer-use`?**

Claude Code skips it at load time and shows a warning asking you to rename it, because the names of built-in servers are reserved. These include `workspace`, `claude-in-chrome`, `computer-use`, `Claude Preview`, and `Claude Browser`. The last two both refer to the built-in server that the Claude Code desktop app's preview pane uses. Passing a reserved name to `claude mcp add` produces an error.

**Does an unset environment variable stop a server from loading?**

No. When a `${VAR}` reference names a variable that isn't set and has no `:-default`, the server still loads with the `${VAR}` text left unexpanded. A warning naming the variable appears in `claude mcp list` and `/mcp`. To clear it, set the variable or add a fallback in the form `${VAR:-default}`.

**Is there always a warning for a missing variable?**

Not in every case. In a remote server's `url` and `headers`, some credential variables read as empty, and Claude Code shows no warning for them.

**A plugin added a server marked `not configured`. Is it broken?**

It isn't. The label means a remote server's `url` is empty, which a plugin can do to leave a placeholder for a connector you configure later. Claude Code shows `not configured` in `/mcp`, `claude mcp list`, and the `/plugin` manager, makes no connection attempt, and reports no error. The `/mcp` detail view says `No URL configured for this server`, and setting the entry's `url` connects it.